# Operator runbook: status codes behind Claude apps gateway complaints

When developers report trouble with Claude Code or Claude Desktop behind a Claude apps gateway, the HTTP status points to the component to inspect.

## 403 on `/managed/settings`
The developer sees `Claude Code may not be enabled for your organization` at startup or `/login`. The gateway's settings route never returns 403 itself, so suspect the `access_control` IP checks or a proxy or WAF in front.
1. Search the audit log for `access.denied` at the failure time; an IP-check denial is recorded there with its reason.
2. Correct the `access_control` lists or the front end.
3. Ask the developer, who is still signed in, to start `claude` again.

## 429 during sign-in
The CLI prints `The gateway is limiting sign-in attempts right now`, or `Request failed with status code 429` on older versions, and the `/device` page may tell first-time users `Too many attempts`. The per-IP sign-in limit was hit.
1. Look for audit events with `result: rate_limited` sharing one or a few `client_ip` values.
2. If the load balancer belongs in `listen.trusted_proxies`, add it first, since otherwise everyone shares its address.
3. Raise `rate_limits` if developers still share a NAT or VPN egress address.

## 404 on `/user/bootstrap`
Claude Desktop says it couldn't fetch its bootstrap configuration. Either the user's matching policy lacks a `desktop` key or no policy matched. Add a `desktop` block to that policy or to the `match: {}` base layer; `desktop: {}` is enough.

## Settings load fails right after sign-in
For `couldn't load your organization's managed settings`, read the reason that Claude Code names. It restarts in place and resumes the conversation. Where a restart isn't possible, such as a background session, the session ends and the sign-in is kept.